Enterprise Admin API key is the name of the credential that authenticates every request to the Plugins API, the Claude Enterprise endpoints for managing plugins. The organization's primary owner creates it in claude.ai, on the **API** page under **Organization settings** (https://claude.ai/admin-settings/api-access). Ownership of the key rests with the organization and not with the individual who made it, so it continues to work after that person leaves. It should never be shared or checked into source control.